# Review of a cleanup plan for an EFS S3 bucket

The plan below concerns an Amazon S3 bucket used as customer-owned storage for Enterprise Frontier Safeguards (EFS), which is in beta on Claude Platform. The bucket was set up with CloudFormation.

```text
1. Take the bucket off the workspace today.
2. Wait for the Draining status to clear.
3. Schedule deletion of the bucket's KMS key.
4. If Anthropic's access breaks, update the stack to repair the IAM roles.
5. If the bucket gets deleted, recreate it under the same name.
```

**Step 1: blocked.** Open Safety Cases come first. Respond to them and wait until they close, or Anthropic might not read the response file.

**Step 2: wrong assumption.** **Draining** is the Claude Console status for a previously used bucket that no workspace uses now, and it has no timer. It lasts until someone deletes the storage destination or selects the bucket for a workspace again. Meanwhile the bucket, versioning, lifecycle rules, KMS key, and IAM roles all stay.

**Step 3: remove.** Disabling the key or scheduling its deletion makes reads and writes start to fail. If it has already been scheduled, cancel within the chosen waiting period of 7 to 30 days and then enable the key, which AWS leaves disabled. After that period the key is deleted and nobody can read the data it encrypted.

**Step 4: replace.** The roles must be restored exactly, but with CloudFormation you don't update the stack, delete it, or add a second one for the bucket. Contact the Anthropic account team at once.

**Step 5: replace.** While the old destination is listed, the name must not be reused. Set up a new bucket with a new name.